**Permitting a skill run versus only mentioning the skill**

A Claude Code user who wants to talk about a skill without allowing it to run should write its name with no slash. Someone who wants to allow a run, while letting Claude decide from the phrasing whether one was requested, includes the slash. That permission lasts for the one message and launches nothing by itself; Claude may run the skill in the course of its response. The form is the slash name after plain text, as its own word with no punctuation attached: `go ahead and /deploy to staging`.